A local news site screens reader letters by placing dozens of them in one Claude API prompt and requesting a JSON list of the ones that break its rules. Before launch, the developer wants the prompt to cover three goals: every letter gets examined, the number of flags isn't fixed, and the reply goes straight into a JSON parser.

The batch moderation prompt pattern ends with notes that address all three. They come after the messages, the unsafe categories and the JSON format:

```text
Important Notes:
- Remember to analyze every message for a violation.
- Select any number of violations that reasonably apply.
- Do not include markdown formatting or code fences in your response.
```

The first note asks for full coverage of the batch. The second leaves the count of violations open. The third asks for bare JSON, which is what Python's `json.loads` then receives.